# A handover conversation about a connector review that disappeared

Priya is taking over a connector from Marco. Their product uses sign-up from your connector, the beta feature in which Claude shows a dialog box offering **Continue with Claude** to people who add a connector. As part of Signing in with Claude, it is a Beta Service whose behavior can change.

**Priya:** Your notes say you requested a review of the connector last week. In the Claude Console it reads **Test link only**. Did the request ever go in?

**Marco:** It did. Has anyone changed the OAuth app since then, the one our live server uses?

**Priya:** I made an edit on Monday, and the app went into review.

**Marco:** That would explain it. When a change to the app starts a review, any open connector request is canceled. The connectors on it drop back to **Test link only** or **Not approved**.

**Priya:** So the app review took our connector request with it. Should I ask again today?

**Marco:** Not yet. Let the app's review end first, and then request the connector review again.

**Priya:** Wouldn't Anthropic support be the place to take this?

**Marco:** Support is the route for a different case. If a Console organization has a data setting such as HIPAA readiness, it can't submit connectors in the Console, so it contacts Anthropic support instead. We submitted in the Console without trouble, and what happened to us was a cancellation.

**Priya:** Then my note for the team is this: a connector that had an open request and now reads **Test link only** or **Not approved** may have been reset by an app change that started a review, and we ask again once that review is over.